When the model in a Claude Managed Agents session on Amazon Bedrock receives only the path of a skill folder and has to locate the skills on its own, it has not been given the service's list of skills. A slow sandbox start can cause this. So can a late change of settings, where the session agent's `bash` settings come to allow the list only after the session's first model request. The behavior is documented for `BetaManagedAgentsSandboxSkillParams`, the folder of skills for the session's sandbox.